**Q: How much writing does the initiating-coverage skill want on forecast assumptions and on scenarios?**

Task 5 (Report Assembly) of the skill, which sits in the equity-research plugin of Anthropic's financial-services repository, gives each of these parts of the final report its own range. Projection Assumptions should run 2,000-3,000 words and go into detail product by product and region by region. Scenario Analysis should run 1,500-2,000 words and state specific parameters for the Bull, Base and Bear cases. These are the two parts that the skill's word-count table marks as critical.